A large system prompt uses up part of the room a conversation has before it is summarized, and cached tokens are not exempt. Anthropic observed this on Claude Haiku 5.5 on October 21, 2026, using the Messages API with the 5-minute cache and automatic caching. System prompt tokens, tokens read from the cache, and tokens written to it all added to one total. The first request whose total had reached the configured trigger set off compaction at a token threshold.